**Screen Reader Mode in Claude Code**

A screen reader is assistive software that conveys the text on a display through speech or braille. For people who use one, Claude Code offers a screen reader mode in its command-line interface, or CLI, the form of the product that runs in a terminal. The mode renders the interface as plain text. Anthropic's stated purpose for it is that a screen reader user can follow what Claude is doing without a terminal layout in the way.

What changes is the presentation of the terminal. With the mode active, Claude Code shows its output as plain labeled lines.

The mode is opt-in, meaning that a user has to switch it on. Three routes exist for doing so, and any one of them is enough:

- a command-line flag, an option typed after the command name: `claude --ax-screen-reader`
- an environment variable, a named value that a program reads from its surroundings: `CLAUDE_AX_SCREEN_READER=1`
- an entry in the Claude Code settings: `"axScreenReader": true`

The three names share the same parts, "ax", "screen" and "reader", but each follows a different spelling convention. The flag uses lowercase words joined by hyphens, the variable uses capitals joined by underscores with a `CLAUDE_` prefix, and the setting runs the words together in camel case.